If a project on Microsoft Foundry needs Claude inference on Azure infrastructure, or needs a US Data Zone deployment that keeps inference within the United States, pick from the Claude models hosted on Azure. One model outside that group is Claude Opus 5.6, ID `claude-opus-5-6`, which Foundry provides only as hosted on Anthropic. Anyone who does choose Claude Opus 5.6 should review its data retention requirement ahead of deployment.